**How to set up a live deal with `--new-deal` in the corporate-legal plugin**

The corporate-legal plugin in Anthropic's claude-for-legal GitHub repository includes a cold-start-interview skill that builds a practice profile, the plugin config that records a legal team's house approach. When a live deal starts, the same skill offers a lighter interview limited to that deal's context. This mode belongs to the M&A module only, and the house approach stays as set in the plugin config.

1. Run the command:

```
/corporate-legal:cold-start-interview --new-deal
```

2. Give the deal code name and the side for this deal, buy-side or sell-side. The side may differ from the house default.
3. Name the target or acquirer, and give the location of the VDR (virtual data room) as a folder path or URL.
4. Name the deal lead, and give the signing date and close date if they are known.
5. State any review thresholds that differ for this deal. The skill asks because deal size can change what gets reviewed. Its own example is that a $50M deal may review smaller contracts than a $1B deal.
6. Identify the outside counsel firm and its lead contact for the deal.

The skill tells Claude to write the answers to a file in a folder named for the deal:

```
~/.claude/plugins/config/claude-for-legal/corporate-legal/deals/[code-name]/deal-context.md
```

From then on, the plugin's skills read two files: the plugin config for the house approach and `deal-context.md` for the specific deal. If the two conflict, `deal-context.md` takes precedence, so a threshold entered at step 5 overrides the house figure for that deal.